**Q: I thought a `Bash` matcher in Claude Code hooks only saw the Bash tool. Why did mine run when Claude started a command with the Monitor tool, and why was my approval ignored?**

In Claude Code v2.1.314 or later, a `PreToolUse` or `PermissionRequest` hook with a `Bash` matcher also runs on shell commands that Claude starts with the Monitor tool. Variants such as `Bash|PowerShell`, `^Bash$` and `Bash.*` count as `Bash` matchers too.

Such a hook has limited power over a Monitor command. It can deny the command, or have Claude Code ask you about it. Its `allow` decision and its `updatedInput`, which would rewrite the command, have no effect. To approve or rewrite Monitor commands, switch to a matcher that includes Monitor, such as `Bash|Monitor`.